**Q: All our Claude apps gateway policies target specific groups. If someone signs in and fits none of them, they're locked out, correct?**

The opposite happens. An authenticated user who matches no policy gets the Claude apps gateway's defaults: every model in the catalog and no managed settings. For a guaranteed default policy, add a `match: {}` catch-all as the last entry under `managed.policies` in `gateway.yaml`, since it matches every authenticated user.

That catch-all is also where organization-wide deny rules belong, because a group policy matches only users whose token carries that group. This one denies `WebFetch` for everyone:

```yaml
managed:
  policies:
    - match: {}
      cli:
        permissions: { deny: ["WebFetch"] }
```